**Adding many credentials to one Claude Tag Bundle**

A script that adds credential after credential to a single Bundle will be stopped if the Bundle reaches its credential limit. From there, two paths exist: put the next credential in a different Bundle, or free a slot by deleting an existing one, which can't be undone. The Claude Tag API, a beta restricted to Claude Enterprise organizations, marks this condition with a `400` and the code `credential_limit_exceeded`.